**My CI step calls `claude -p` and I only log stderr. A run failed and the log was empty. How do I detect failures properly?**

Check the exit code and capture both streams. A non-interactive Claude Code run, started with `-p`, returns 0 when it succeeds and a non-zero code when it fails.

Where the message lands depends on the kind of failure. A mistake on the command line, namely an invalid flag, goes to stderr before the run even begins. Certain failures that happen inside the run are printed as the result on stdout, and missing authentication is one example. A job that records only stderr can therefore miss the explanation, which may be what happened in your pipeline. Log stdout as well and let the exit code decide whether the step passed.